Every week Grace, who archives lectures for an online cooking school, would like recordings of the live classes to appear in the school's own cloud storage without anyone fetching and re-uploading files. The school's video app runs on the Zoom Video SDK, which has a feature for this called BYOS, short for Bring Your Own Storage. As described by the Video SDK skill in the partner-built Zoom plugin (anthropics/knowledge-work-plugins), Zoom saves cloud recordings directly into the customer's Amazon S3 bucket, so no downloading is required.

Two prerequisites apply. The school needs a Video SDK account with the Cloud Recording add-on, which Universal Credit includes, and it needs an AWS S3 bucket. Zoom's official documentation for the feature is at https://developers.zoom.us/docs/build/storage/.